**Product wants to know which of our prompts trigger refusals most, broken down by model. What's the minimum data to capture? Mixed SDK shop.**

Two values per refusal: the category and the model. Recording `stop_details.category` and `model` each time the Claude API declines a request lets you see which prompts and which models produce refusals.

The category field is spelled differently in some SDKs:

| SDK | Category field |
|---|---|
| Java, PHP | `stopDetails.category` |
| C#, Go | `StopDetails.Category` |

Let `stop_reason` being `refusal` trigger the log entry. The category is `null` when a refusal maps to no named category, so your report needs a bucket for those. With fallback set up and every model declining, `model` names the last one.